# Design Note: Isolation and Limits for an MCP Task Receiver

**Scope.** This note collects the safeguards that SEP-1686 (Tasks, created 2025-10-20) recommends for a receiver, meaning the Model Context Protocol party that creates and executes tasks on behalf of a requestor. SEP-1686 is the historical record of the experimental tasks feature in the `2025-11-25` specification. All items below are SHOULD-level recommendations.

**Who can see a task.** Task IDs should be scoped so that they do not grant unauthorized access. If the receiver supports sessions, it binds each task to the session that created it. If it uses authentication, it binds each task to the authentication context. Calls to `tasks/get`, `tasks/list` or `tasks/result` that target a task from another session or auth context are rejected.

**When there is no binding.** A receiver that implements neither form of binding should state the limitation clearly in its documentation. Without binding, task results may be reachable by any requestor able to guess the task ID.

**How fast requests can arrive.** Four operations call for rate limits:

- task creation, to prevent resource exhaustion
- task status polling, to prevent denial of service
- attempts to retrieve task results
- task listing requests, to prevent denial of service

**How much can accumulate.** The receiver caps the number of concurrent tasks per requestor and sets a maximum `keepAlive`, the time in milliseconds that results stay available after completion. The maximum prevents indefinite resource retention. Both ceilings should be documented as well as enforced. Expired tasks are cleaned up promptly to free resources, and monitoring and alerting track resource usage.